A form-builder product streams requests to Claude Sonnet 5.6 and has asked for tool input to arrive piece by piece. Most tools now fill the preview gradually, yet one tool sometimes shows nothing and then delivers its whole input in a single burst. The developer compares definitions and finds that this tool carries one extra flag:

```json
{
  "eager_input_streaming": true,
  "strict": true
}
```

In the Claude API, `eager_input_streaming: true` normally turns off the buffering and validation of a tool's input parameters, so fragments stream as they are generated. On Claude Opus 5.6 and Claude Sonnet 5.6, a tool that also sets `strict: true` is still checked, and its input can arrive all at once at the end.

The burst is therefore expected on these two models. The preview for that tool should cope with receiving everything late, rather than counting on a steady run of `input_json_delta` events.